**Q: I'm building a support tool with two parts: a quick step that decides which team gets a message, and an assistant that should feel fast but still be smart. Same Claude model for both?**

The two parts match two different models. Deciding which team receives a message is routing, and Claude Haiku 5.5 is meant for high-volume, latency-sensitive tasks of that kind. Classification and extraction are the other typical examples, so pulling an order number out of each message would also suit Haiku 5.5.

For the assistant, look at Claude Sonnet 5.6, which offers the best combination of speed and intelligence in the current Claude lineup. A reasonable starting design uses Haiku 5.5 for the routing step and Sonnet 5.6 for the conversation.